**Retrieve a Memory Store (Amazon Bedrock): fields in the 200 response**

Retrieve a Memory Store, the beta Amazon Bedrock endpoint `GET /anthropic/v1/memory_stores/{memory_store_id}`, returns a JSON object for a Managed Agents memory store, which is a named container for agent memories. Anthropic's example 200 response has eleven top-level fields: `id`, `archived_at`, `backend`, `created_at`, `created_by`, `description`, `metadata`, `name`, `resource_arn`, `type` and `updated_at`.